In one morning, a junior in-house attorney at a hotel group has to answer a colleague in sales and a long-standing outside partner who needs a quick reply. She suspects that the same voice will not suit both. The `/legal-response` skill in Anthropic's Legal Productivity Plugin tells Claude to adjust tone on four factors when it generates a response.

Audience covers internal versus external, business versus legal, and individual versus regulatory authority. Relationship distinguishes a new counterparty, an existing partner and an adversarial party. Sensitivity ranges across a routine inquiry, a contentious matter and a regulatory investigation. Urgency separates a standard timeline from an expedited response. Her sales colleague is an internal business audience, while the second message goes to an external, existing partner on an expedited basis. Neither draft is legal advice, and both should have qualified legal review.